Passengers ask a ferry line's chat assistant about sailings, and its developer wants `claude-haiku-5-5` to consult the hosted timetable server more eagerly than it does now. He searches the server's connection settings for some kind of eagerness dial and finds none.

The timetable is attached through the MCP connector, a beta Messages API feature that connects to remote Model Context Protocol (MCP) servers. A server definition holds only `type`, `url`, `name` and `authorization_token`. How readily Claude calls MCP tools is steered in the system prompt.

Left alone, `claude-haiku-5-5` calls a tool when a request maps to the tool's described capability and answers general knowledge questions about the service directly. To lean toward lookups, the developer writes an instruction of his own in the system prompt, such as "Check the timetable tools before answering anything about departures." Wording in the other direction asks for more restraint.